Dev maintains a small podcast-recording app for Windows. He added a button meant to switch off a guest's picture from the producer's machine, wired it to the video control object, and wonders why that object offers no way to name the guest.

The explanation is the scope of `IZoomVideoSDKVideoHelper` in the Zoom Video SDK for Windows. The Windows API reference in the Zoom plugin for Claude puts it plainly: "Controls YOUR camera. Does NOT control remote users' video." Its `startVideo()` method turns the local camera on and `stopVideo()` turns it off. Neither takes a user argument, and both return `ZoomVideoSDKErrors`.

```cpp
IZoomVideoSDKVideoHelper* video = sdk->getVideoHelper();
ZoomVideoSDKErrors on = video->startVideo();
ZoomVideoSDKErrors off = video->stopVideo();
```

On the producer's machine these calls affect the producer's camera only, so Dev relabels the button as the local camera toggle.